**I'm new to buying this stuff. My understanding is that the Claude Team plan has audit logs and SCIM just like Enterprise. Is that correct?**

That is mistaken. Anthropic's Claude Team plan includes SSO (single sign-on) and domain capture, but it does not include SCIM provisioning or audit logs. Claude Enterprise is the plan with the fuller set: SSO, domain capture, SCIM provisioning, role-based permissions, audit logs, custom data retention, the Compliance API and an option for US-only inference. So SSO and domain capture appear on both plans, while an organization that wants SCIM or audit logs from one of these two plans would find them only in Claude Enterprise.